**What the MCP Inspector treats as a secret**

The MCP Inspector (v2) is a developer tool for connecting to Model Context Protocol servers, and it handles real credentials. It keeps them out of `mcp.json`, `client.json` and `oauth.json` and puts them in a separate secret store, so that sharing, committing or syncing those three files does not leak them.

These values go to the secret store:

- the OAuth access, refresh and ID tokens that the Inspector acquires, subject to `MCP_INSPECTOR_PERSIST_TOKENS`;
- identity provider (IdP) session tokens from enterprise-managed authorization;
- each server's OAuth client secret, and the enterprise IdP client secret;
- dynamically registered client secrets, with their registration access tokens;
- the `env:` values of every stdio server.

`headers` are the exception. The Inspector writes them to `mcp.json` exactly as entered, so an API key or a static `Authorization` value placed in a header remains in that file.

The store itself depends on the host. Secrets go to the OS keychain when there is one. Some hosts cannot reach a keychain: Linux without libsecret or a running Secret Service, a headless server or SSH session with no D-Bus session, and Android/Termux. There the Inspector switches automatically to `~/.mcp-inspector/secrets.json`, which is unencrypted unless you supply a key. The switch shows in only two places: a warning on stderr when the store is selected, and a footer in the web client's settings dialogs.

This file store exists for machines without a keychain and is weaker than one. Keeping secrets in it is a moderate risk even when the file is encrypted.